**My manager wants a percentage: what share of yesterday's Claude requests had no end customer attached?**

Get it from the usage endpoint of the Usage and Cost Analytics API, which reports what Anthropic received. Group by user profile (the `uprof_` ID identifying each end customer) with these query settings:

```text
group_by[]=user_profile_id
limit=1000
```

Leave out `time_bucket_width` and use a short, recent range such as one day. You get a row per user profile with usage, plus one row where `user_profile_id` is `null` for usage that named none. Page through the entire report, then compare that row's `requests` with the total across all rows.

This works on the Claude API and Claude Models on Google Cloud (Anthropic managed). The API is in beta and needs a beta header.